The prerequisites for setting up Keycloak to accept workload authorization grants from a self-hosted Claude Managed Agents deployment are four. Keycloak must be at an `https` URL with no redirect. Its clock and the clocks of the deployment's servers must differ by less than 30 seconds. The administrator needs the deployment's issuer URL and key set file, along with the MCP server's exact URL and the names of its scopes.